BlackRock Advisor Center's listing in the Claude marketplace states that "All analysis is advisor driven." The financial advisor brings the questions and the client context, while the connector provides objective portfolio insights and analytics. The listing also sets limits on what the connector does: it does not provide investment advice, and it does not recommend or place trades.